**Why removing a host still prompts a restart**

Users of Claude Desktop on third-party (3P) are asked to restart when an administrator removes a permitted host, even on version 20.3155.0 or later. The reason is that some Code sessions, those running over SSH, in WSL, or with background work, hold on to the previous host list until they start again. Other open chats, tasks, and Code sessions normally pick up the new list on their next message, once the app's configuration check has run. The list in question is the egress allowlist, `allowedEgressHosts`.